An Enterprise Frontier Safeguards (EFS) Terraform apply that ends with nothing created may have hit a taken bucket name, in your AWS account or someone else's, or a region outside standard AWS, such as GovCloud (US) or China. A mismatch between your provider's region and the `region` variable also halts it. Passing "Test setup" further requires that the bucket sit in the region entered in the Claude Console. Use the region from the Console's command, or us-east-1, Anthropic's recommendation, if it gives no other, and set it through `AWS_REGION`.